**New to Managed Agents here. After I delete something from a session, where does the response tell me which resource got removed?**

In the `session_resource_id` field. The Claude API's beta Delete Session Resource endpoint, `DELETE /v1/sessions/{session_id}/resources/{resource_id}`, answers with a confirmation object called `BetaManagedAgentsDeleteSessionResource`. Its `session_resource_id` is a string containing the ID of the session resource that was deleted, for example `"sesrsc_011CZkZBJq5dWxk9fVLNcPht"`.

The names differ between request and response: the URL's path parameter is `resource_id`, whereas the response field is `session_resource_id`. You'll also see a field named `id` with the same value in that object, but it's deprecated, so rely on `session_resource_id`.